Four people at a craft brewery have typed the address of the keg-tracking service into different places, each slightly differently. The developer wonders which variants will still let the inventory agent pick up its stored credential.

Claude Managed Agents (beta) normalizes both the vault credential's `mcp_server_url` and the `url` declared for the agent's MCP (Model Context Protocol) server before comparing them. It lowercases the scheme and host, and strips default ports and trailing slashes. For a declared `url` of `https://kegs.example.com/mcp`:

| Credential `mcp_server_url` | Result |
| --- | --- |
| `https://Kegs.Example.com/mcp/` | Match: host casing and trailing slash are ignored |
| `https://kegs.example.com:443/mcp` | Match: default port |
| `https://kegs.example.com:8443/mcp` | No match: non-default port |
| `https://api.kegs.example.com/mcp` | No match: different subdomain |
| `https://kegs.example.com/v2/mcp` | No match: different path |

With no matching credential, the connection is attempted unauthenticated.